**`agent.thread_message_received` and `agent.thread_message_sent`: how direction is named**

`agent.thread_message_received` and `agent.thread_message_sent` are the message-direction events of Claude Managed Agents (beta), and their names are relative to the thread whose stream carries them. The first means a message arrived on this thread from another thread. The second means this thread sent a message. For example, when the primary thread's agent delegates a task to a subagent, that task appears on the child thread's own stream as `agent.thread_message_received`.